The access form at https://claude.com/form/mcp-tunnels is the way to request MCP tunnels on Claude Platform, which are in research preview. The Claude Platform procedures do not carry over to Claude Enterprise for three tasks: tracking expiry dates, responding to a compromised tunnel and removing a tunnel. Claude Enterprise customers have distinct steps for each of them.